**`key_name` has two meanings**

`key_name` appears in the `provider_config` for both Google Cloud KMS and Azure Key Vault when a customer-managed encryption key (CMEK) is added through the Claude Platform Admin API, and it holds a different kind of value in each. Under `"type": "gcp"` it is the full resource name, beginning with `projects/`. Under `"type": "azure"` it is just the name of the key. The two Python dictionary entries look like this:

```python
# "type": "gcp"
"key_name": "projects/<your-project-id>/locations/<region>/keyRings/<your-keyring-name>/cryptoKeys/<your-key-name>"

# "type": "azure"
"key_name": "<your-key-name>"
```